One level of delegation is the depth limit for Claude Managed Agents multiagent sessions (beta). The coordinator has a `multiagent` configuration, and an agent listed on its roster must not have one of its own. In this Python SDK example only `lead` sets the field:

```python
verifier = client.beta.agents.create(
    name="Verifier",
    description="Checks one extracted file against its source. Give it both paths.",
    model="claude-sonnet-5-6",
    system="Report every mismatch you find.",
)
lead = client.beta.agents.create(
    name="Pipeline lead",
    model="claude-opus-5-6",
    system="Send each file to Verifier. Start a workflow run for hundreds of files.",
    multiagent={"type": "multiagent_20261001",
                "subagents": {"type": "enabled", "predefined_agents": [verifier.id]},
                "workflows": {"type": "enabled"}},
)
```